**Worked example: web fetch and a custom command in one Claude API turn**

An application gives Claude two tools: `web_fetch`, a server tool that Anthropic runs, and `run_command`, a user-defined client tool that the application runs. Suppose Claude calls both in one group of parallel tool calls:

```json
{
  "stop_reason": "tool_use",
  "content": [
    {
      "type": "server_tool_use",
      "id": "srvtoolu_01HxbWnMRmbWyMfUtJKC45rA",
      "name": "web_fetch",
      "input": { "url": "https://example.com/article" }
    },
    {
      "type": "tool_use",
      "id": "toolu_01PjgRJLbXrXEMZwDNYLnBqk",
      "name": "run_command",
      "input": { "command": "uname -a" }
    }
  ]
}
```

The first call is a `server_tool_use` block, and its `srvtoolu_` ID prefix marks it as server-executed. No result accompanies it. The API held back the fetch and returned at once so that the client tool could go first, which is why the stop reason reads `"tool_use"` instead of `"pause_turn"`. An Anthropic-schema client tool such as the Bash tool would have triggered the same behavior.

The application runs the command and replies with a user message containing nothing but one `tool_result` for each client call:

```json
{
  "role": "user",
  "content": [
    {
      "type": "tool_result",
      "tool_use_id": "toolu_01PjgRJLbXrXEMZwDNYLnBqk",
      "content": "Linux demo-host 6.8.0-52-generic x86_64 GNU/Linux"
    }
  ]
}
```

That request keeps the `tools` array unchanged. Removing `web_fetch` would cause a 400 ending in ``but no `web_fetch` tool was provided``.

The API then adds the command output to the assistant turn that is still open, performs the postponed fetch, and lets Claude carry on. Because Claude called `web_fetch` directly, the next response opens with a `web_fetch_tool_result` block whose `tool_use_id` is `srvtoolu_01HxbWnMRmbWyMfUtJKC45rA`. Newly generated content and a fresh `stop_reason` follow it.